`"defer"` is the fourth `permissionDecision` value for a Claude Code `PreToolUse` hook, alongside `"allow"`, `"deny"`, and `"ask"`. It is available in non-interactive mode with the `-p` flag. When the hook, which runs before a tool call executes, returns `"defer"`, the turn ends with the tool call preserved. An Agent SDK wrapper can then collect input and resume.

```json
{"hookSpecificOutput": {"hookEventName": "PreToolUse", "permissionDecision": "defer"}}
```